Claude Code usage can land on the organization's provider account at API rates while each developer's claude.ai subscription goes unused and uncharged. That billing outcome holds when developers connect through the organization's gateway, a proxy between Claude Code and the model provider, and do so with a gateway credential. Going through the gateway on a saved claude.ai login, with no gateway credential or company sign-in, is billed to the subscription instead.